MCP tunnels, which connect Claude to MCP servers inside a private network, existed as a research preview before they became generally available on Claude Enterprise. Anthropic's Claude changelog says that tunnels from the research preview keep working. It also warns that they do not move over automatically to the generally available version.